**Why one broken listener does not stop an email sync**

An email sync in the email-agent demo (anthropics/claude-agent-sdk-demos, Claude Agent SDK, TypeScript) survives a listener that throws. Listeners are event-driven scripts with a handler function, and an exception from one handler is caught and written to the console while the remaining listeners proceed:

```typescript
try {
  const context = this.createContext(listener.config);
  await listener.handler(data, context);
} catch (error) {
  console.error(`Listener ${id} failed:`, error);
}
```

This guard around every `listener.handler(data, context)` call is located in `ListenersManager.checkEvent()`.